**`client.organization.invites.retrieve` and `delete` (Anthropic TypeScript SDK)**

`client.organization.invites.retrieve(inviteID)` fetches one organization invite in the Anthropic TypeScript SDK. It calls GET /v1/organizations/invites/{invite_id} and returns an `OrganizationInvite`. The method `client.organization.invites.delete(inviteID)` deletes that invite by calling DELETE /v1/organizations/invites/{invite_id}, and its return type is `InviteDeleteResponse`. Both take the invite ID as their single argument. The invite methods do not include `update`.

```
client.organization.invites.retrieve(inviteID) -> OrganizationInvite
client.organization.invites.delete(inviteID) -> InviteDeleteResponse
```